The Skill & Command Reference in Anthropic's Claude for Financial Services repository (anthropics/financial-services) is a set of tables, one for each of four vertical plugins, which are bundles of skills and slash commands grouped by line of business. The four are financial-analysis (core modeling, Excel, deck QC), investment-banking (deal materials and execution), equity-research (coverage and publishing) and private-equity (sourcing through portfolio operations). Each row gives a skill name, its slash command and a description. Not every skill has a command: comps-analysis is paired with `/comps`, for example, while deck-refresh is listed without one.